Nine tools come with one estate-planning plugin in the Claude marketplace. Six have names that begin with `get_`: `get_clients`, `get_estate_risks`, `get_estate_snapshot`, `get_executive_summary`, `get_extraction_result` and `get_lookback_report`. The other three are `find_client`, `list_documents` and `upload_extract_document`. This set of tools is supplied by Wealth.com, the plugin that brings clients' estate plans, tax returns and documents into Claude for financial advisors.